Pasting a supplier's API token into each task prompt was meant to be temporary at a bakery-ordering service. The developer looked for something better, read in the hosted Claude Managed Agents guides that environment variable credentials aren't supported with self-hosted sandboxes, and kept pasting.

That statement is about the hosted service. Her company runs its own self-hosted Claude Managed Agents server, where these credentials do work. With one, the sandbox holds only a placeholder, and the egress gateway, `cma-egress`, inserts the real value into requests to the hosts that the credential lists.

There are two conditions. The gateway is off by default, and the server accepts these credentials only after it is turned on. Creation follows the "Add a credential" guide, but the server applies additional rules, such as requiring `networking` of type `limited`. A request that breaks one gets a `400` error naming the field.